**`/heapdump --with-text`**

`--with-text` is an option of Claude Code's `/heapdump` memory command that lets you see the text using the memory. On Claude Code v2.1.359 or later, the heap snapshot omits message text unless you add it. Make sure Remote Control is off, then run this in a terminal session:

```
/heapdump --with-text
```

The `.heapsnapshot` file then contains your full conversation and credentials, so don't share it.